**Am I right that the quarterly review in Anthropic's metrics-review skill is where next quarter's OKRs get set?**

Yes. In the metrics-review skill of Anthropic's product-management plugin, the Quarterly Business Review ends with two actions: setting OKRs (Objectives and Key Results) for the next quarter and adjusting product strategy according to what the data shows. It is a 60-90 minute session attended by product, engineering, design and leadership, meant as a strategic assessment of product performance. Before setting new goals, the group scores the quarter's OKRs, analyzes the quarter's trends for all L1 metrics (the product health indicators), makes year-over-year comparisons, considers competitive context such as market changes and competitor movements, and discusses what worked and what did not.